A team that wants a lower bill has four things to adjust: how context is managed, which model is selected, how extended thinking is set, and whether preprocessing hooks are used. A team that wants oversight can follow its token usage and put spend limits in place. Together these are the ways to manage and reduce the cost of Claude Code, whose charges come from API token consumption.